**Q: One of our customers just snaps a picture of a print with pen marks on it and sends that as the quote request. Can the Claude for Manufacturing plugin do anything with that?**

It can, with a review step attached. A phone photo of a marked-up print is one of the five arrival formats for a request for quotation (RFQ) that the plugin's customer-inquiry-intake skill lists. For this format the skill tells Claude to extract what is visible in the photo and to mark the line for human review, so a person checks it. The skill also sets a limit that applies to photos as well as drawings: Claude is told never to infer a tolerance from a photograph of a drawing.